Retention of Claude's cross-conversation files rests with whoever builds the application, since the files are held in client-side storage that the developer runs. On the question of zero data retention, abbreviated ZDR, the feature is eligible, although Covered Models are subject to restrictions. Both points describe the memory tool on Claude Platform, through which Claude 4 and later models request file operations that the application carries out.